**I pasted my agent's custom tool JSON (`input_schema` and all) into the Managed Agents session tool runner's `tools` list in TypeScript. Isn't that the definition it wants?**

That JSON declares the tool on the Claude Managed Agents agent and contains no code to execute. The runner (`client.beta.sessions.events.toolRunner`) takes `betaZodTool` definitions, which have four fields: `name`, `description`, `inputSchema` (camelCase, holding a Zod schema) and an async `run` function that returns the result.

```typescript
import { betaZodTool } from "@anthropic-ai/sdk/helpers/beta/zod";
import { z } from "zod/v4";

const runTests = betaZodTool({
  name: "run_tests",
  description: "Run the test suite",
  inputSchema: z.object({ test_path: z.string() }),
  run: async () => "All 42 tests passed.",
});
```

Note that `z` is imported from `zod/v4`. Keep `name` the same as on the agent, and pass the result as `tools: [runTests]`.